An operations engineer for a warehouse planning agent reviews Claude API logs and finds two kinds of warning about earlier reasoning. No request failed, so she wonders whether either needs work.

Both do. They are entries in `input_transformations`, the array returned with the beta header `thinking-binding-controls-2026-08-01` by models that support thinking. The shared reason, `prefix_binding_mismatch`, means the content ahead of a thinking block isn't what that block recorded, and the developer is responsible for fixing it. The `type` tells what happened to the block:

- `thinking_dropped`: the block was removed from what Claude read.
- `thinking_mismatch_allowed`: Claude read the block unchanged, and it is billed. This type shows up only on some models, and only when `thinking.block_binding.prefix_mismatch_behavior` is unset.

In either case she should search for what the agent's code altered before the first listed block, such as `system`, `tools`, or an earlier message.